**`user_profile_already_linked` needs two handlers**

`user_profile_already_linked` appears late in Claude Platform OAuth linked billing (beta). The pushed authorization request succeeds even when a conflict exists, so nothing warns the app beforehand. The first handler belongs on the redirect URI, which carries `error=user_profile_already_linked` and the app's `state` value if the person returns to the app. The second belongs on the code exchange, because the token endpoint returns the error when the connection was made after the approval.